**Two layers behind a structured output request**

Structured outputs on Claude Platform make Claude's response follow a JSON schema that travels with the request in `output_config.format`. The feature is stable on the Claude API, Amazon Bedrock and Microsoft Foundry, among other platforms. Using it well means separating two layers: what the API requires of a schema, and what an SDK does to a schema before sending it.

The first layer is the set of structured outputs schema rules. They span four areas: the JSON Schema features that are supported, property order, complexity limits, and schema compilation. Some requirements show up in every raw schema. Each object needs `additionalProperties` set to `false`, and an unsupported feature makes the request return a 400 error. Keywords that do not belong to JSON Schema, such as OpenAPI's `nullable`, have to be removed as well.

The second layer is the structured outputs SDK helpers. This topic concerns how the SDKs transform schemas, and it includes options specific to three languages: Java, PHP and Ruby. The Rust SDK gives a concrete picture of a transformation. Passing a schema through `anthropic::json_schema::transform()` before sending it moves constraints that the API does not support into field descriptions.

A raw schema is plain JSON that comes from a file, an OpenAPI spec or code that builds it at runtime, rather than from a type in the programming language. A developer sending one checks it against the schema rules. A developer who wants to know how an SDK rewrites a schema, or which choices exist in Java, PHP or Ruby, looks to the SDK helpers.